**Q: I just took over our Anthropic account. A CMEK is attached, and I see no `anthropic_access` events. Does that mean nobody viewed anything, or that logging is off?**

The attached key doesn't settle it. `anthropic_access` events come from Access Transparency, the feature that records human access to your covered content by Anthropic personnel in the Compliance API Activity Feed. Attaching a customer-managed encryption key (CMEK) can turn the feature on, but an organization that already has a key attached might still not have it on.

To find out, contact your Anthropic account representative and ask whether Access Transparency is on. Until you have that answer, don't read an empty result as proof that no views took place.